While seeding a test database, a QA engineer creates a person record that has a name but no date of birth, and he wonders whether the server should refuse it.

According to the resource examples reference in the `fhir-developer` skill of Anthropic's experimental Claude for Healthcare plugin, the FHIR R4 Patient resource has no required fields. Every element is optional, so a missing `birthDate` is not a missing required field. The skill's sample Patient shows what a fuller record carries: `id`, `meta` with `versionId` and `lastUpdated`, an `identifier` array of `system`/`value` pairs, `name` with `family` and a `given` array, `gender` and `birthDate`.

```json
{
  "resourceType": "Patient",
  "id": "example",
  "meta": {"versionId": "1", "lastUpdated": "2024-01-15T10:30:00Z"},
  "identifier": [{"system": "http://hospital.example.org/mrn", "value": "12345"}],
  "name": [{"family": "Smith", "given": ["John"]}],
  "gender": "male",
  "birthDate": "1990-05-15"
}
```